**Seeing the best evidence and the disagreements**

To learn how well each issue in an investigation is supported, an attorney gets an issue-by-issue view of the log entries rated most significant, documents that corroborate them, and conflicts still unresolved. To learn where accounts diverge, the attorney gets every `contradicts_entry` link in the log, each explained with the nature of the conflict, the entries involved, and any documents that bear on it. The first is the strength query and the second the conflict query of the internal-investigation skill in Anthropic's claude-for-legal employment-legal plugin.